**Short visible output, yet the turn ends early**

A Java team built an agent on Claude Opus 5.6 that refactors legacy billing code. They capped response length at a modest number because the text they see coming back is never very long. Even so, bigger refactors get cut off partway.

The cause is hidden usage. Thinking counts toward `max_tokens` even when it isn't returned to the application, so a limit sized to the visible output can end a long turn early.

For agentic coding with Claude Opus 5.6, set the limit to 128,000 and stream the response:

```json
{"max_tokens": 128000}
```

In the Java SDK the parameter is `maxTokens`, the same spelling PHP uses; C# and Go use `MaxTokens`. The team should make both changes together: raise `maxTokens` to 128,000 and switch the call to streaming.